**Two teammates, two ways to set up a 9am audit**

Lena lives in her terminal, while her manager Owen prefers a browser. Both want Claude to look over the project's dependencies each morning without anyone starting it.

What they need is a Claude Code cloud scheduled task, a saved prompt that runs on Anthropic's infrastructure when triggered (research preview, formerly called a routine). It has two entry points. Owen can go to claude.ai/code/routines, give the task a name, write instructions describing what Claude should do in each session, pick a repository and choose a trigger.

Lena can stay inside Claude Code, run the `/schedule` command and describe the job in plain language:

```
/schedule daily dependency audit at 9am
```

The idea is the same from either entry point, so each of them can pick whichever suits their workflow.